A new systems administrator at a publishing house inherits the Claude setup for Slack. He wants to see which service logins his predecessor stored, and he hopes to copy one key out for reuse elsewhere.

He can see the entries but not the keys. In the beta Organization API, Claude Tag stores credentials in a Bundle, the package attached to Slack channels or workspaces. List Bundle Credentials returns the credentials a Bundle holds, newest first by `created_at`, so the most recent additions lead the list. Get Bundle Credential returns one of them by identifier:

```
GET /v1/organizations/claude_tag/bundles/{bundle_id}/credentials
GET /v1/organizations/claude_tag/bundles/{bundle_id}/credentials/{credential_id}
```

Neither call returns a secret. The administrator can review what exists through these endpoints, but the key he wanted to copy will not appear in either response.